Last quarter, the maintainer of a plain-English-to-SQL helper picked a Claude model at its default settings and then dialed effort down until quality slipped. A colleague now suggests the opposite extreme: pay to test every model at every effort level.

Each plan has a flaw. Fixing the model at default effort and then tuning effort cannot find the configuration that is frequently cheapest, a stronger model at lower effort. A full factorial grid does find it, but only by paying for every cell (one model and effort pairing), most of them in the expensive corner.

The recommended approach treats model × effort as one surface and searches it with a staircase walk. Model tiers form rows, effort notches form columns, and a monotone walk from the top-left corner follows the edge of acceptable quality on the helper's own eval, skipping the expensive corner.